**Questions and answers on Sentry's use of Claude Managed Agents**

*What did Sentry need in order to turn a diagnosis into a pull request?*

Sentry is a software monitoring platform, and its AI debugging agent, Seer, produces a root cause analysis (RCA) for an issue. Converting that analysis into a finished pull request required a coding agent. Running one would have required Sentry to build sandboxing, lifecycle management and an agent runtime.

*What did Claude Managed Agents contribute?*

It provided those components: the secure agent runtime, the sandboxing and the lifecycle management. Anthropic's case study on Sentry says the company would otherwise have spent months building them.

*Did Sentry's customers play a part in the choice?*

They did. A large number were already working with Claude Code, both locally and for cloud-based development, and they wanted something that joined Sentry's debugging capabilities to Claude's coding strengths.

*Does Seer run only when a developer asks for help?*

No. Seer root-causes and fixes the most actionable bugs in the background, and it also assists developers in real time. Both kinds of work run on the same Managed Agents infrastructure.

*What scale does the case study report?*

It lists two volume figures among Sentry's achievements with Claude. One is the ability to efficiently process over 1 million RCAs a year. The other is near immediate reviews on over 600k pull requests a month.